No tool should run on arguments that the application has not yet examined. That holds for every tool call Claude makes through the Claude API, whether the tool searches a database or reads a forecast. Order matters here, since a check made after the function has run comes too late to stop a bad value from being acted on. The practice is called validating inputs, and Anthropic's guidance is to do it always, ahead of execution.